Sana created a Managed Agents session from her Rust bot and now wants to pass something into it. She looked among the methods of `client.beta().sessions()`, saw `create`, `retrieve`, `update`, `list`, `delete` and `archive`, and found nothing that sends.

Sending lives one level down in the Anthropic Rust SDK, on the session's events resource. The beta method `client.beta().sessions().events().send(EventSendParams)` sends events to a Managed Agents session. It issues `POST /v1/sessions/{session_id}/events`, and awaiting it returns a `BetaManagedAgentsSendSessionEvents`. That type belongs to the send call: it is not a session record (`BetaManagedAgentsSession`), and it is not the `BetaManagedAgentsSessionEvent` found in the pages that `list` returns. Sana builds an `EventSendParams` value, passes it to `send`, and types the result accordingly.